**Multi-Agent Research System (Claude Agent SDK demo)**

The Multi-Agent Research System is the `research-agent` demo in the `anthropics/claude-agent-sdk-demos` repository. It is a Python program that takes a topic and coordinates specialized subagents to research it. A subagent is a secondary agent to which the coordinating agent delegates one part of the job. The demo handles any topic, and its end product is a comprehensive PDF report that includes data visualizations.